# Troubleshooting the Claude Code status line

The status line is the bar at the bottom of Claude Code that displays the output of a script set in the `statusLine` setting. These are some symptoms and their causes.

**The bar vanished while a permission prompt was open.**
That behavior is expected. Claude Code temporarily hides the status line during certain UI interactions, among them permission prompts and the help menu.

**I edited the script file, but the bar looks the same.**
Changes to the script show up the next time an update trigger re-runs it. A new assistant message is one such trigger, and switching the permission mode is another.

**A slow script sometimes never shows its result.**
When another update fires before the current run has finished, Claude Code cancels the run in flight. A script that takes a long time leaves more room for a new trigger to interrupt it.

**A clock or git segment freezes while background subagents work.**
Event-driven triggers can go quiet when the main session is idle, for example while a coordinator is waiting on background subagents. Add `refreshInterval` to `statusLine`. It re-runs the command every N seconds (minimum `1`) on top of the event-driven updates, which keeps time-based or externally sourced segments current.

**Link text appears but can't be clicked.**
Clickable text is produced with OSC 8 escape sequences and requires a terminal with hyperlink support, such as iTerm2, Kitty, or WezTerm. Check the gesture too: it is Cmd+click on macOS and Ctrl+click on Windows and Linux.